# Questions from an IT help channel owner about Claude Tag

*What has to be in place before Claude Tag can work the channel?*
Claude Tag is Claude added to a channel as @Claude. Two systems get connected to the IT help channel: the IT knowledge base and the ticket queue. Claude is then given the job as a standing responsibility, an assignment that continues for each new request.

*Will Claude approve requests in my place?*
No. A request that needs your decision reaches you as one complete ticket, filed by Claude with the context and assigned to you. The decision remains yours. Filing the ticket requires the ticketing tool to be connected to the channel with write access.

*Where do the instructions I give Claude end up, and who can see them?*
They are kept in channel memory, Claude's store of instructions for that channel. Anyone in the channel, not only the owner, can read it and correct it.

*Can I get an overview without reading every thread?*
Yes. Ask Claude to post a summary of the week's requests as a routine, a job that runs at a time you set. Include your time zone with the time. An example request:

> @Claude, every Monday at 9 am Central European Time, post a summary of last week's requests in this channel.

*Does that summary cover only the requests that mentioned Claude?*
No. The weekly summary can include posts that never tagged Claude.